# Predict the outcome: five situations with Claude's computer toolset in Python

`MyDesktop` is a subclass of `BetaAbstractComputerToolset20260801`, the beta Python SDK class for Claude's computer use tool. It implements `screenshot`, `left_click`, `type`, and `key`. `display` is your desktop wrapper, and `ask_user()` is your function that asks a person.

```python
from anthropic import Anthropic

client = Anthropic()
with MyDesktop(
    display,
    confirm=lambda context: ask_user(f'Allow the "{context.member}" tool?'),
) as desktop:
    runner = client.beta.messages.tool_runner(
        model="claude-opus-5-6",
        max_tokens=1024,
        tools=[desktop],
        messages=[{"role": "user", "content": "Open the text editor."}],
    )
    for message in runner:
        print(message)
```

**The `confirm` argument is deleted.** The constructor raises a configuration error, since the driver implements `type` and `key` and neither has been turned off with `configs`.

**`left_click` receives the coordinate `[300, 200]` and the text `"shift"`.** The driver should click at that pixel position in the image that `screenshot` returned as `BetaScreenshotResult(data=data, media_type="image/png")`, where `data` is a base64 PNG, while holding shift. The method returns nothing, and Claude reads "Clicked."

**`left_click` receives `None` as its coordinate.** The click belongs at the cursor.

**A click fails, and two more computer calls follow in the same turn.** The tool runner answers both with `Not executed: an earlier computer action in this turn failed.` A loop you write should use that exact text. Browser calls get a different one.

**A teammate wants to add the browser agent's URL policy.** The class has none, and it has no file policy or state report either. It takes `configs`, `confirm`, and `tool_configs` (TypeScript: `toolConfigs`), passed as for the browser class.